Component View, the set of embeddable UI components in the Zoom Meeting SDK for Web, is the installation that the Zoom plugin's Meeting SDK web reference marks as recommended. It is installed from npm:

```bash
npm install @zoom/meetingsdk
```

The reference notes that the CDN provides `ZoomMtg`, which is Client View, the full-page meeting experience. `ZoomMtgEmbedded`, the object for Component View, has to come through npm instead.